**Plugin: a connector plus a skill**

A plugin for Claude can bundle a connector with a skill. The connector is an MCP server as Claude users see it, and it supplies tools that Claude can call. The skill teaches Claude when to use that connector. A developer can submit both to the directory, where people find them in Claude. Building a plugin also suits someone who wants to package skills and an existing connector without writing a server.